A nonprofit's operations director wanted evidence that the Claude login repair had worked before announcing it to staff. The organization uses Ping Identity with SCIM provisioning, a setup in which Enterprise plans and Console organizations can hit an email mismatch between provisioned seats and SSO logins.

Her administrator can run a few checks. He takes a sample of provisioned people and confirms that each email in the provisioning log matches the format SSO sends. He asks an affected person to clear browser cookies for claude.ai and log in via SSO. He also confirms that people aren't creating free accounts. If emails are updated in SCIM but someone still can't log in, he looks for rogue free orgs or ghost accounts (seats under the wrong email), then has the person clear cookies and retry.